**A foundation handing out millions in grants must have a pretty big staff. Didn't Brian Impact Foundation have plenty of people to screen fellowship candidates?**

It did not. Anthropic's case study on Brian Impact Foundation reports a lean team, with just 13 people managing millions of dollars in grants, and notes that most nonprofits run lean in the same way. Project director Soomin Syd Kim described the effect on candidate screening: "Even though you try your best to go through every candidate in a very equitable way, you run out of time and resources." That shortage is the problem the foundation's team turned to generative AI, and Claude in particular, to address.